An IT support lead gets a ticket: a developer restarted Claude Code to receive browser chat messages, typed a few, and saw none of them arrive. The developer can't tell whether anything was switched on.

The startup screen is the first place to look. Channels, a research preview feature, are MCP servers that push events into a running Claude Code session, and the `--channels` flag enables them:

```bash
claude --channels plugin:fakechat@claude-plugins-official
```

At launch, Claude Code shows a channels notice stating that messages from `plugin:fakechat@claude-plugins-official` inject directly in this session. If the plugin isn't installed or isn't on the approved allowlist, a warning line naming the problem appears below that notice.

The support lead asks the developer to restart and read out that line. A missing plugin is fixed with `/plugin install fakechat@claude-plugins-official`. In a Team, Enterprise, or managed Console organization, an admin must also have enabled channels in managed settings.